Retrieve a Memory, a beta endpoint that fetches one text document from a memory store, can be called on the Claude API with curl. The URL contains the store ID and the memory ID. The request sends a version header, the `agent-memory-2026-07-22` beta header, and the API key as a bearer token:

```bash
curl https://api.anthropic.com/v1/memory_stores/$MEMORY_STORE_ID/memories/$MEMORY_ID \
    -H 'anthropic-version: 2026-10-21' \
    -H 'anthropic-beta: agent-memory-2026-07-22' \
    -H "Authorization: Bearer $ANTHROPIC_API_KEY"
```